An on-call engineer is paged at night because checkout has slowed down, and she wants to ask what is happening in ordinary sentences instead of clicking through monitoring screens. Her company keeps its monitoring in New Relic. The New Relic connector, listed in the Claude marketplace, fits this need. It connects Claude to New Relic so that she can investigate production systems in plain English, working from her live observability data. The listing sums up its purpose as "Query observability data, triage incidents, and analyze telemetry in Claude." She adds it from the marketplace page with the Add to Claude button. After that, her questions about the slowdown are answered from the data her New Relic user can reach.